Detaching a customer's bucket and redirecting a customer's requests are separate events when a platform on Claude Platform ends Enterprise Frontier Safeguards (EFS). A platform that has only sent the traffic elsewhere will find the bucket, and any key, still attached to the workspace linked to the customer's user profile. The detachment happens when that linked workspace is archived, a step in deleting the user profile. There is no way to reverse archiving.